**I assumed that `active: true` in an introspection response is all my MCP server needs to see. Is that enough to accept the token?**

No. A Model Context Protocol (MCP) server that validates opaque tokens through token introspection must reject the token unless three conditions all hold:

- `active` is `true`.
- `aud` is present and contains the expected audience, which is usually your server's URL.
- `exp` is in the future.

RFC 7662, the introspection standard, makes `aud`, `scope` and `exp` optional, so your authorization server may leave them out of its responses. Check that it returns all three, and enable any that it omits. When a response arrives without `aud` or without `exp`, reject the token even though `active` is `true`.